**Fixing outdated numbers in a Claude doc's visuals**

Suppose the figures in a connected Google Sheets file changed this week, yet the visual in your Claude Docs status report still shows last week's values. Nothing refreshes it until someone makes a request, and the request is simply to have Claude fetch the latest data from the connected app. A connection to the app doesn't keep the visual current, because charts and diagrams in Claude Docs never update on their own.